# Comparing the content types in the Energy Aspects connector for Claude

The Energy Aspects connector, listed as a plugin in the Claude marketplace, pulls from three kinds of material. They differ in form and in what they hold.

| Content type | Form | What it holds |
|---|---|---|
| Research publications | In-depth research | Analysis and forecasts |
| EA Live posts | Posts from analysts | Intraday market commentary |
| Timeseries library | Quantitative series | Supply, demand, inventories, flows, and prices |

Publications and EA Live posts both carry the firm's written views. The publications go into depth and include forecasts, while EA Live posts comment on the market within the day.

The timeseries library is the numerical part of the connector. A timeseries is a sequence of values ordered by time, and this library spans five subjects: supply, demand, inventories, flows, and prices. It also supports point-in-time queries against historical releases, so a query can be directed at an earlier release of the data.

Four tools make up the connector's interface:

```
get_ea_live_posts
get_insight_and_data
get_publications
get_timeseries_data
```

Three of the four names echo a content type. `get_publications` shares its noun with the research publications, `get_ea_live_posts` names EA Live posts, and `get_timeseries_data` names timeseries. The remaining tool, `get_insight_and_data`, has a name that does not single out one content type. The marketplace listing for Energy Aspects gives these four names without describing each tool individually.